A regional sales manager is drafting a proposal in Claude and needs to check her company's rules on logo use and tone. Those rules are kept in Frontify, and she would rather stay in the conversation than go looking for them elsewhere.

The Frontify plugin addresses this. It is listed in the Claude marketplace on claude.com, where its summary reads "Access your brand guidelines, assets and creative templates." According to the listing, brand knowledge stored in Frontify "travels wherever you're working in Claude," so the guidelines, assets and templates her company keeps there are available while she writes the proposal.

To set it up, she opens the listing at claude.com/marketplace/plugins/frontify and selects "Add to Claude," a link that opens in a new tab.